403 and 503 are handled the same way on both Claude API requests for Anthropic's zero data retention (ZDR) eligibility list, the one that finds versions and the one that downloads a file. A 403 error says the credential doesn't have the role these requests need, which is developer or higher. A 503 error calls for trying the request again. Both requests use the `platform-efs-attestation-2026-11-05` beta.